**Q: Were Claude Code artifacts open to everyone at launch, including individual users?**

No. When Anthropic launched artifacts in Claude Code on June 18, 2026, it made the feature available in beta to Claude Team and Enterprise organizations. An artifact is a live, shareable web page that Claude Code builds from a session's work. At launch, the feature was offered from two places: the Claude Code CLI and the desktop app. Viewing was less tied to a particular tool, since the resulting pages could be opened in any browser.